Citation provision relevance has a target of 80 percent for a Claude customer support chatbot, and the base for that figure matters. It is counted over interactions where additional information could be beneficial, and in 80 percent of those Claude should provide relevant links or sources. The metric is one of the task criteria, and it tracks two properties of what is offered: frequency and relevance.